**A 400 when archiving a Managed Agents session right after streaming**

A 400 from `client.beta.sessions.archive` directly after a streamed turn can be a timing problem. In Claude Managed Agents, the event stream may already have delivered `session.status_idle` while the stored session record reads `running` for a moment longer. The remedy is to poll `sessions.retrieve` and archive only once that status has settled. The Claude Cookbook wraps the polling in a Python function in its `utilities.py`, named `wait_for_idle_status`, which is called between streaming and archiving.

```python
from utilities import stream_until_end_turn, wait_for_idle_status

stream_until_end_turn(client, session.id)
wait_for_idle_status(client, session.id)
client.beta.sessions.archive(session.id)
```